**Our C# startup check wraps `new AnthropicClient()` in a try/catch to detect a bad profile name. Does that still catch anything in v13?**

Not for a missing profile. In the Anthropic C# SDK v13 (API version `2026-10-21`), a client given no credential in code searches the environment when it is first used, not when it is constructed. An `ANTHROPIC_PROFILE` that names a nonexistent profile therefore throws from the first request, so your error handling has to cover that call. Note also that an empty `ANTHROPIC_API_KEY` or `ANTHROPIC_AUTH_TOKEN` counts as unset. If a deployment leaves both blank, the client moves on to `ANTHROPIC_PROFILE`, and a wrong name there surfaces at that first request.